**`client.Beta.Sessions.List` in the Anthropic Go SDK**

`client.Beta.Sessions.List` is the Anthropic Go SDK's beta method for listing sessions, and it calls GET /v1/sessions with an `anthropic.BetaSessionListParams` value. Its page type is `pagination.BidirectionalPageCursor`, holding `anthropic.BetaManagedAgentsSession` items. That sets it apart from the list methods for environments, environment work, agent versions and session events, all of which return `pagination.PageCursor`.

```go
client.Beta.Sessions.List(ctx context.Context, params anthropic.BetaSessionListParams) (*pagination.BidirectionalPageCursor[anthropic.BetaManagedAgentsSession], error)
```